Yuki maintains a tutoring app with a fallback plan: when needed, a student's conversation moves from the newest model to an older one partway through. She stores everything the model returns, including its reasoning, and resends it on each turn. She wonders whether that stored reasoning can travel with the conversation.

It can go in only one direction. The reasoning comes back in thinking blocks, and Anthropic's changelog for Claude Fable 5.1 and Claude Mythos 5.1 says: "Thinking blocks can be sent back only to the model that produced them or a newer one".

A thinking block produced by Fable 5.1 can therefore go back to Fable 5.1 or to a newer model. It cannot go to an older model such as Claude Fable 5. Yuki's fallback path must not send Fable 5.1 thinking blocks to the older model.